Two analysts at a consulting firm sit in different groups, yet both see identical Claude Code settings. One of them asks the IT lead, Hannah, why their groups make no difference and where the shared settings come from.

Hannah can check with the Claude API's Get Claude Code Managed Settings Configuration endpoint, `GET /v1/organizations/claude_code/managed_settings/configuration`, and look at `mode`, the field that says how the organization serves managed settings. Suppose it shows:

```json
"mode": {
  "type": "organization"
}
```

That explains what the analysts see. In `organization` mode every member receives the organization settings, and those settings are set in claude.ai, so claude.ai is where Hannah goes to adjust them. Settings that vary by role-based access control (RBAC) Group belong to the other mode, `rbac_groups`. The endpoint is in beta and available to Claude Enterprise organizations only; it needs an organization-level Admin API key with the `read:claude_code_managed_settings` scope and the header `anthropic-beta: ce-claude-code-managed-settings-2026-10-06`.